A commuter app wants a plain-language digest of the service bulletin that a transit agency posts online as a PDF. The developer has a link and would rather not write download code.

On the Claude API, the link itself can be the source. The user message holds a `document` block with a `url` source, then a `text` block with the question. With the Python SDK, where `bulletin_url` is the PDF's address:

```python
client = anthropic.Anthropic()
message = client.messages.create(
    model="claude-opus-5-6",
    max_tokens=1024,
    messages=[
        {
            "role": "user",
            "content": [
                {"type": "document", "source": {"type": "url", "url": bulletin_url}},
                {"type": "text", "text": "Which routes change this month?"},
            ],
        }
    ],
)
print(message.content)
```

The digest comes back in `content` as text blocks. Token consumption appears under `usage`, split into `input_tokens` and `output_tokens`. This works unless an organization admin has turned off PDFs by URL.